"Take the current time inside the workflow and give the date and time to every agent." is the `system` prompt line that supplies something a Claude Managed Agents (beta) dynamic workflow run otherwise lacks: its agents don't know the date or time. Today the workflow can read the clock, in UTC, so the line works even for an agent that has no `bash` tool. The API doesn't promise that clock access.